A project lead is preparing the repository of an ad-generation tool so that its automated pipeline can publish to npm, and she needs to know which credential to create and where it goes.

The QuickDesign CLI has a one-time setup for maintainers, in two steps. First, she creates a granular access token on npm, at https://www.npmjs.com/settings/~/tokens, with scope `@quickdesign`, read+write access and bypass-2FA. Second, she adds that token to the repository as a GitHub secret named exactly `NPM_TOKEN`, under Settings → Secrets and variables → Actions. After this setup, publishes run through the GitHub Actions workflow in `.github/workflows/publish.yml`, where a tag push to `main` triggers `npm publish` for `@quickdesign/cli`.